**`client.messages.create` in the transcription examples**

`client.messages.create` is the Anthropic Python SDK method that the Claude Cookbook document transcription examples use to send an image and its instruction to Claude. All five examples pass the same three arguments: `model`, `max_tokens` set to 2048, and `messages`.

```python
from anthropic import Anthropic

client = Anthropic()
MODEL_NAME = "claude-opus-5-5"
response = client.messages.create(model=MODEL_NAME, max_tokens=2048, messages=message_list)
```

`message_list` is a list holding one user message, whose content consists of an image block and a text block.